**Can I tell my director that our Inference hooks server rules on everything that reaches Claude?**

That would overstate it. In a Claude Enterprise organization, the real-time allow or deny verdicts from your AI security server apply only to governed requests and covered files.

Governed requests are the inference requests behind a user's conversation or session. Model calls made by some features that Anthropic runs for you, such as hosted Claude Security scans (beta), aren't governed and aren't sent to your endpoint. System prompts are never sent either.

Covered files are those that file checks handle. File checks are in beta, need **Check files** on, and examine files that members upload on claude.ai, but they don't cover every upload or every way that content reaches Claude.